**payroll-prep: pay periods that straddle month end**

The payroll-prep skill in Anthropic's Small Business plugin addresses pay periods that sit in two months, such as one ending the 31st with a pay date on the 4th. Claude is told to ask once whether the business accrues and to post cash to the pay date, rather than posting the whole entry to the period end date. If the business accrues, Claude splits the wages; if it does not, Claude must not invent accrual entries for books that have never had them. A wrong guess either understates the month's labor cost or lands the cash in the wrong period.